Agent Skills are supported on seven models in Claude's Fable and Mythos families. Fable has three: `claude-fable-5-2`, `claude-fable-5-1` and `claude-fable-5`. Mythos has four: `claude-mythos-5-2`, `claude-mythos-5-1`, `claude-mythos-5` and `claude-mythos-preview`. A Skill is a modular package of instructions, metadata and optional resources that Claude uses automatically when relevant. A number of Opus, Sonnet and Haiku models support the feature as well.